**Q: Am I right that editing a Zoom Room tag and deleting it both go through the tag's own ID, with no room ID in the path?**

Yes. In the Zoom Rooms API, both operations address the tag at `/rooms/tags/{tagId}`:

```http
PATCH https://api.zoom.us/v2/rooms/tags/{tagId}
DELETE https://api.zoom.us/v2/rooms/tags/{tagId}
```

`PATCH` edits the tag under operation ID `editZoomRoomTag`, and `DELETE` deletes the tag under operation ID `deleteZoomRoomTag`. Deleting a tag is a different operation from un-assigning tags from a room, which is `DELETE /rooms/{roomId}/tags` (`unassignZoomRoomTag`). The Zoom plugin's `rooms.md` endpoint inventory, in the anthropics/knowledge-work-plugins repository, lists all three under Zoom Rooms Tags.